`isDesktopExtensionEnabled` is a Claude Desktop device key, a setting that an IT administrator installs on a macOS or Windows computer with a device management tool. Setting it to `false` has two effects on that computer: desktop extensions that are already installed stop loading, and members can't install new ones. A desktop extension is a local MCP server packaged as an `.mcpb` file. The key applies whichever account signs in and takes priority over organization settings.